**Q: Here's my worry. A user types something incomplete into my Claude API agent, like asking when their warranty runs out without saying when they bought the thing. Is the agent stuck making a calculation with a missing date?**

Claude can recognize when it needs more information. Consider an agent with datetime tools such as `get_current_datetime`, which gets the current date and time, and `add_duration_to_datetime`, which adds time to a given date. A user asks, "When does my 90-day warranty expire?" The 90 days have to be added to a purchase date that the user never gave. Claude knows to ask when the item was purchased before it calculates the expiration date, so the question to the user comes first and the date arithmetic follows.